A finance analyst's internal dashboard estimates Claude API spending across several models, and the developer hardcoded one discount for reused prompt text: a tenth of the input price everywhere. The forecasts for some models come out too high.

In prompt caching, a cache hit is a read of a previously cached prompt prefix, and the price of hits and refreshes varies by model. The dashboard needs three rates, each a multiple of the base input price. Claude Fable 5.2, Claude Mythos 5.2, Claude Fable 5.1 and Claude Mythos 5.1 charge 0.025x. Claude Opus 5.6, Claude Opus 5.5, Claude Sonnet 5.6 and Claude Sonnet 5.5 charge 0.05x. All other models use the standard 0.1x. As a check, Claude Fable 5.1 and Claude Fable 5 both cost $10 per million base input tokens, yet hits cost $0.25 and $1 respectively.